Read and Send iMessages is an extension listed in the Claude marketplace on claude.com. It connects Claude to the iMessage app on macOS, so that Claude can send, read and manage messages through Apple's Messages app. The marketplace listing sums it up in one line: "Send, read, and manage messages through Apple's Messages app."